**Why connector access stays the same when connector permissions arrive**

Nobody in a Claude Enterprise organization gains or loses connector access at the point when Anthropic turns on connector permissions. The limit for each member is still set entirely by the organization-wide tool policy, because the custom roles that already exist add no restriction of their own. Any tightening comes afterward, when an admin first configures the roles and narrows from that starting point. The mechanism is a seeded grant: each existing custom role gets "All connectors" set to "Always allow," the most permissive level.